Reader agents in the anthropics/healthcare contracts skill handle only two things: the rescue pass, for whatever the toolless extraction could not finish, and surfaces with no CLI. They are launched as plain parallel Agent calls in one message, 10-wide (`getMaxToolUseConcurrency`). After a real run, parallelism is checked with this query:

```
sql "SELECT worker, min(created_at), max(created_at) FROM findings WHERE run_id='<id>' GROUP BY worker"
```

The time windows for the workers should overlap, not chain end-to-start.